A game publisher has been told it qualifies for Zero Data Retention (ZDR) on Claude's most capable models. Its platform lead is drafting next quarter's staffing plan and assumed that Anthropic's staff would look at anything safety monitoring flags.

Under Enterprise Frontier Safeguards, the Messages API offering that gives eligible organizations this ZDR, the assumption is wrong. Anthropic Human Review is always off, so the publisher's own team reviews the flagged cases that automated safety monitoring finds. The plan also needs storage: Sealed Safety Data, the encrypted copies of prompts and responses, is written to storage that the organization owns.

Reviewers can work from the publisher's internal tools through the Safety Cases API. It lets those tools list Safety Cases, read their flagged messages, and send the team's response.